**Getting generated scripts off a personal laptop**

Right now, the route analyzer for a cycling club executes whatever code the model writes on the treasurer's own laptop. Half the scripts fail on missing libraries, and he is uneasy about letting them loose beside his photos. The club owns no servers, yet the scripts must download elevation data.

Claude Managed Agents, in beta, offers an Anthropic-managed cloud sandbox for this. It is a secure sandbox with preinstalled packages and network access.

The choice is made in the environment, the configuration that says where sessions run. He creates an environment that uses the cloud sandbox, creates an agent with his model, prompt and tools, and starts a session (a running agent instance) that references both. Commands and file operations then happen in the sandbox. Using cloud sandboxes requires an organization without HIPAA readiness enabled.